**Answering `500` rather than `401` when signing keys never arrived (C# MCP server)**

A C# Model Context Protocol (MCP) server needs the authorization server's signing keys to verify tokens. If not a single key download has succeeded, ASP.NET Core's bearer authentication replies `401` by default. To return `500` instead, have the failure path request the configuration, a call that throws in exactly this case. That logic belongs in the `OnAuthenticationFailed` event of `JwtBearerEvents`, set within `AddJwtBearer`:

```csharp
OnAuthenticationFailed = context => context.Options.ConfigurationManager!
    .GetConfigurationAsync(context.HttpContext.RequestAborted),
```